Server-managed settings, the HKCU registry, and the output of a policy helper are the wrong places for requiring a claude.ai or Enterprise Admin Console sign-in, because Claude Code disregards that key in all three. The working locations are the machine's MDM policy, if it has one, or otherwise a managed settings file, whose value holds even beneath server-managed settings. The key is `enforceAnthropicSignIn` (v2.1.329 or later), shown here in `managed-settings.json` next to the organization's UUID:

```json
{
  "forceLoginOrgUUID": "xxxxxxxx-xxxx-xxxx-xxxx-xxxxxxxxxxxx",
  "enforceAnthropicSignIn": true
}
```